Performance Discernment is the AI Fluency framework's evaluation of how an AI behaved during an interaction. Claude Academy's AI Fluency Framework Foundations course suggests applying it to Claude's responses with three questions. Was Claude attentive to your specific question and responsive to feedback and direction? Is terminology used appropriately for the topic? How do tone and style affect the clarity of the explanation?